# UX specification: consent and confirmation screens for a Claude desktop assistant

This specification covers a travel booking assistant built on `claude-opus-5-6` and the computer use tool, which lets Claude see a desktop through screenshots and operate its mouse and keyboard while our application executes each action.

**Screen 1: activation.** Computer use stays off until the end user has been told the relevant risks and has consented. The text explains prompt injection in plain terms: in some circumstances Claude follows commands that appear on a webpage or inside an image even though they conflict with our instructions, and such content can also lead it into mistakes.

**Screen 2: confirmation.** The assistant pauses and asks a human before any task that requires affirmative consent, and before any decision that might have meaningful real-world consequences. Triggers include:

- a cookie banner waiting to be accepted
- a payment or other financial transaction about to be completed
- terms of service about to be agreed to

**Screen 3: none for credentials.** The design offers no field that passes account logins to the model. Withholding sensitive data guards against information theft and helps isolate Claude from data and actions that injected content could abuse.

**Engineering assumptions behind the screens.** Computer use has risks that standard API features lack, and internet access heightens them. Besides human confirmation and withheld logins, two more precautions apply. The desktop runs in a dedicated virtual machine or container with minimal privileges, to prevent direct system attacks or accidents. Its internet access is limited to an allowlist of domains, to reduce exposure to malicious content.